# How to Install and Verify commerce-agents

These steps set up the anthropics/commerce-agents repository, the reference for shopping and merchant agents on Claude, and confirm that a change passes its checks.

**1. Match the toolchain.** The Python code targets Python 3.11+ and uses type hints and `pydantic` schemas. Linting uses `ruff`, configured by the root `ruff.toml`, and tests use `pytest`, configured by the root `pytest.ini`. The web apps are written in Next.js and TypeScript.

**2. Install the Python packages.** `requirements.txt` installs the repository's seven packages with their pinned dependencies, and `scripts/install.sh` runs that install. For development, `requirements-dev.txt` adds pytest and ruff.

**3. Install the web workspace.** The `examples/` folder is the npm workspace:

```bash
(cd examples && npm ci)
```

Each vertical under `examples/<vertical>/` has `api/`, `data/`, `storefront-web/` and `merchant-web/`. The examples use ports 8000-8003, 3000-3003 and 3100-3103. Code that the verticals' APIs and web apps share is in `examples/demo_common/` and `examples/web-shared/`.

**4. Know where the tests are.** Every package keeps its own `tests/`. The root `tests/` folder holds the suites that span packages, exercising both roles on all three paths (the Messages API, the Claude Agent SDK and Managed Agents).

**5. Run the checks.**

```bash
ruff check . && ruff format --check . && pytest && python scripts/check.py
python scripts/verify_all.py          # adds deploy dry runs and web builds
```

The last command of the first line matters after certain edits. Changing prompt text, a tool description, a skill or a fence notice means re-deriving `system.md`, the derived file in each role's `managed-agents/` directory, and `scripts/check.py` compares them. The second line extends verification with deploy dry runs and web builds.